**My LiteLLM `config.yaml` lists only one Claude model, so that's all the gateway can reach. Is it fine to reuse our existing provider API key for the Office add-in gateway?**

The configuration file doesn't limit the gateway in that way. LiteLLM has pass-through routes that can forward any provider path using the gateway's provider credential, and these routes need no entry in `config.yaml`. A short model list therefore doesn't define everything that can be sent to the provider with that credential.

For a LiteLLM gateway serving the Claude for M365 Office add-ins, give it a provider credential that you use only for that gateway, and do so before users connect. LiteLLM, a third-party proxy that Anthropic doesn't endorse, maintain, or audit, describes the routes at https://docs.litellm.ai/docs/pass_through/anthropic_completion.